The renewal is signed, and the attorney who handled it wants the finished engagement out of his active list. He hesitates, worried that removing it will erase the record. The matter-workspace skill in the employment-legal plugin of Anthropic's claude-for-legal repository archives rather than deletes. He runs:

```
/employment-legal:matter-workspace close zenith-renewal
```

Here `zenith-renewal` is the slug, the matter's short identifier. The `close` subcommand logs the close date in the matter's `history.md` and moves the folder from `matters/<slug>/` to `matters/_archived/<slug>/`, both under `~/.claude/plugins/config/claude-for-legal/employment-legal/`. The skill's instruction on this point is "never delete." A closed matter is no longer active, but it remains readable for retention and conflicts purposes. If it was the active matter, the `Active matter:` line in the practice-level CLAUDE.md becomes `none — practice-level context only`.